**Rewording the system prompt while replaying earlier thinking**

Suppose a conversation returns one of the model's earlier thinking blocks and the developer then alters the system prompt. With Claude Haiku 5.5, Claude Sonnet 5.5, Claude Opus 5.5, or Claude Fable 5.1 on the Claude API, that request can fail with status 400. Anthropic's cache measurements from October 2026 made such edits without rejection because they left `prefix_mismatch_behavior` unset and the API passed their failing blocks. The feature behind the rejection is prefix checks on thinking blocks.